# Worked example: a `/recent` command in a Claude Code mod

This JavaScript mod for Claude Code adds a `/recent` command that prints the five most recently modified files in the working directory, followed by the output of `git status`. It uses the mods API, which every hook receives as `$`.

```javascript
on('session.start', async ($, e, next) => {
  await $.command.register({ name: 'recent', description: 'Show recently changed files' })
  return next(e)
})

on('command.run', { command: 'recent' }, async ($, e) => {
  const entries = await $.fs.list('.')
  const newest = entries
    .filter((entry) => entry.mtimeMs > 0)
    .sort((a, b) => b.mtimeMs - a.mtimeMs)
    .slice(0, 5)
    .map((entry) => entry.name)

  let status
  try {
    const result = await $.process.run(['git', 'status'])
    status = result.exitCode === 0 ? result.stdout : result.stderr
  } catch (err) {
    status = 'git did not start or did not finish in time'
  }
  return { text: newest.join('\n') + '\n\n' + status }
})
```

The path `'.'` is relative. Both `$.fs` and `$.process` resolve relative paths against the working directory of the session, or of the subagent whose event the hook is handling.

`$.fs.list` covers one directory and doesn't descend into subdirectories. Each entry has the shape `{ name, kind, size, isLink, mtimeMs }`. For a file, `mtimeMs` is the modification time in milliseconds since the epoch. Every other kind of entry gets `0`, which is why the filter drops those. The same namespace has `read(path)`, `write(path, text)`, `exists(path)`, and `stat(path)` for working with the files it finds.

`$.process.run` takes an argument list and involves no shell. A failing command still resolves to `{ exitCode, stdout, stderr }`, so the code checks `exitCode` itself. The `catch` block handles the two cases that reject: the program can't start, or it is still running at the timeout, which is 30 seconds by default.